**Pause agent** and **Resume** bracket the repair of an agent flagged by risk detection in Claude Managed Agents. On the page that lists the agent's findings, an administrator clicks **Pause agent** and confirms. Next, the administrator applies the fix and updates the existing sessions. The last step is to click **Resume** and confirm with **Resume agent**.